# How Zoom Tokens Are Renewed and Ended: A Comparison

The `zoom-oauth` skill, a reference file in the partner-built Zoom plugin in the `anthropics/knowledge-work-plugins` repository, describes how access continues or stops under different Zoom authorization flows. Two flows show the contrast clearly: Device Authorization, for devices without browsers, and Client Authorization, the chatbot flow.

| Question | Device Authorization | Client Authorization (chatbot) |
|---|---|---|
| Is there a refresh flow? | Yes, identical to User Authorization, using the `refresh_token` grant | No |
| How does the app get a fresh access token? | It exchanges its refresh token | It requests a new token once the 1-hour lifetime ends |
| What if the refresh token expires? | The app restarts the device flow at Step 1 and requests a new device code | Does not apply |
| Can the access token be revoked? | Yes | Yes |

Revocation is the part these flows share. The skill says one call works for every authorization type:

```bash
POST https://zoom.us/oauth/revoke?token={ACCESS_TOKEN}

Headers:
Authorization: Basic {Base64(ClientID:ClientSecret)}
```

A successful revocation returns `{"status": "success"}`.

Access can also end from the user's side. When someone removes an app, Zoom delivers an `app_deauthorized` webhook to the app's Deauthorization Notification Endpoint URL. According to the skill, this notification goes to public apps alone; a private or dev app does not receive it.